Internal operations and runbooks is the fifth and last macOS Video SDK scenario in the Zoom plugin, a partner-built Claude plugin in the anthropics/knowledge-work-plugins GitHub repository. It covers controlled sessions for two uses, incident response and executive communications. Detailed telemetry is integrated into the scenario, and so are recovery procedures.